**Our Java config passes `apiKey` and an `authToken` that's often `null`. Will Anthropic's v3 builder reject that?**

Not while the token is `null`. In the Anthropic Java SDK v3 (API version `2026-10-21`), the `AnthropicOkHttpClient`, `AnthropicOkHttpClientAsync` and `AnthropicBackend` builders accept one credential: `apiKey`, `authToken` or `configurationProvider`. A `null` or an empty `Optional` isn't counted. Once two real values land on the same builder, `build()` throws an `IllegalStateException` that names them, where v2 sent both the key and the token.

```java
// v3: build() throws an IllegalStateException when both are set
AnthropicClient client = AnthropicOkHttpClient.builder()
    .apiKey(apiKey)
    .authToken(authToken)
    .build();
```

Make sure your config never fills in both at once.